Entries in `model_id_overrides` are required on a self-hosted Claude Managed Agents server whose `inference.provider` is `vertex` (Claude Models on Google Cloud, Google managed) or `foundry` (Microsoft Foundry) whenever agents need a model newer than the server's release. Add the model there and restart your servers. The entry is needed even when the IDs match: if your account uses the model's Claude API ID, the kind of ID that agents name, map that ID to itself.